Leads keep going cold at a wedding photographer's studio, and she asks her assistant what to hook up so that follow-ups stop slipping. Under the smb-onboard skill in Anthropic's Small Business plugin, Claude is told to answer in two moves: state the function needed, then ask what she already uses without naming a vendor.

The skill's model wording for customer follow-up is: "For customer follow-up, the two pieces I'd want are a CRM and your inbox. What do you use for a CRM today?" A CRM is the system where she tracks leads and customers. No brand appears until she names one herself. The skill gives a reason for this approach: owners already know what the well-known products do, and a recommendation written like a product page is heard as an ad instead of advice.